**`--transform` with no match in a response body**

In the `ant` CLI for the Claude API, `--transform` applies a GJSON path to the response. If the path runs against a response body and matches nothing, the command fails: it prints an error and the body to stderr, prints nothing to stdout, and exits with code 1. This covers commands that return one resource and list commands run with `--format raw`. The request has already been sent by then, so a command that creates or changes a resource still does so.